Prompt 04's queue in the Claude Code Migration Kit reads `migration/manifest.tsv`, and that file comes from the migration order after the dependency map passes a clean review round. Prefix and extension substitutions apply the naming rules in §4 of the rulebook, and `wc -l` supplies the unit count in place of a narrated figure. The dependency-map prompt builds it with `make_manifest.py`:

```
python3 scripts/make_manifest.py --order migration/depmap/order.txt --out migration/manifest.tsv --sub '<source prefix>=<target prefix>' --sub '<source ext>=<target ext>'
```